Through the bash tool, Claude can request Git operations and backups for the application to run in its shell. `git status && git add . && git commit -m "message"` checks the working tree, stages changes and commits them. `tar -czf backup.tar.gz ./data` packs a data directory into a compressed archive. For long-running agent workflows on the Claude API, Git can also serve as a checkpoint-and-recovery mechanism.